# A Conversation About Claude's Blender Connector

*A studio lead answers a new artist's questions.*

**How does Claude see my work at all?**
Through Blender's Python API. The Blender connector gives Claude access to the scene you have open, so it can read it and act on it directly.

**I've never written Python. Is that a problem?**
No. You say what you want, and Claude writes the Python and runs it. If you'd like to review the code or learn from it, ask to see it first.

**Is it rewriting my .blend file as it goes?**
It operates on the open scene instead of the file. What it changes applies to your session, and those changes reach the disk when you save in Blender.

**What should I try on the project I just inherited?**
Point it at a Geometry Nodes modifier you didn't build. Claude can go through the node groups in the order data flows through them and explain each one. Ask for the notes as frame labels inside the node editor, so the explanation is kept in the file once you save.

**And the shot that renders slowly?**
A request like this works:

> For each mesh in the scene, report its polygon count alongside how large it appears in the active camera's final render. Sort by polygon count and flag anything that's heavy but small on screen.

The flagged meshes are the ones using many polygons while taking up little of the frame.